**Briefing: Zoom WebSocket limits and keep-alive**

*Reference.* `connection.md` ("WebSockets - Connection Management") is a detailed guide, with JavaScript examples, to managing WebSocket connections to Zoom. It belongs to the websockets skill of the Zoom plugin, found at `partner-built/zoom-plugin` in Anthropic's knowledge-work-plugins GitHub repository.

*Connections.* The guide says each subscription gets 1 connection. Opening another on the same subscription closes the one already open.

*Message size.* No figure is given. The guide says to check the Zoom docs for current limits.

*Timeout.* The guide describes the connection timeout as varying and tells clients to implement keep-alive, meaning periodic pings that maintain the connection.

*Keep-alive pattern.* The `WebSocketManager` example sends a ping every 30 seconds, provided the socket's `readyState` equals `WebSocket.OPEN`:

```javascript
startHeartbeat() {
  // Ping every 30 seconds
  this.pingInterval = setInterval(() => {
    if (this.ws && this.ws.readyState === WebSocket.OPEN) {
      this.ws.ping();
      console.log('Ping sent');
    }
  }, 30000);
}
```

Three socket events drive it. `open` starts the heartbeat, `pong` is logged as a sign that the connection is alive, and `close` calls `stopHeartbeat()`, which clears the interval:

```javascript
this.ws.on('open', () => {
  console.log('Connected');
  this.startHeartbeat();
});

this.ws.on('pong', () => {
  console.log('Pong received - connection alive');
});

this.ws.on('close', () => {
  this.stopHeartbeat();
});
```